The example `calculator` tool in the Claude Cookbook "Tool evaluation" recipe (Python, September 2025) does not support `round()`, `int()`, `math.floor()` or other `math` module functions. In the sample report's mortgage task, which asked for a result rounded to 2 decimal places, the agent (loop configured with `claude-sonnet-4-6`) computed 1,013.3706196517716 with the tool. It tried those rounding methods, found them unavailable, and rounded the value to 1,013.37 manually.